A genealogy site's backend posts pre-encoded binary data through the Claude client's generic request method, passing the bytes in the same argument that it uses for dictionaries. On 0.x releases of the `anthropic` Python SDK this worked. On 1.x it breaks.

Version 1.x separates the two jobs on `client.get`, `post`, `put`, `patch` and `delete`. Whatever is passed as `body=` is always JSON-serialised, so raw `bytes` no longer work there. Raw payloads go through `content=`:

```python
# 0.x
client.post("/v1/example", body=b"raw payload", cast_to=httpx.Response)

# 1.x
client.post("/v1/example", content=b"raw payload", cast_to=httpx2.Response)
```

If the site later sends large data in chunks, an iterator for a streaming upload also belongs in `content=`. Note the second edit in the example: `cast_to` now names `httpx2.Response`, because the SDK's HTTP layer moved from `httpx` to its maintained fork, `httpx2`.